# Worked example: a status page built and revised with Claude Tag

A team tracks open items in a Slack channel and wants something people can open in a browser. Priya posts a request to Claude Tag, Claude in Slack, in that channel:

```text
@Claude build a status page from the open items in this channel and post the link here.
```

For deliverables like dashboards and status pages, Claude Tag publishes a web page hosted on claude.ai and puts the link in the Slack thread. Everyone with access to the channel can open it. Priya can request updates by writing in the same thread.

Weeks later the thread has gone quiet, and Marco spots a stale number on the page. He can post in the channel, and the page was published from a channel, so Claude is still watching it for comments. He starts a comment on the summary table and writes:

```text
@claude the churn figure in the summary table is from July. Pull the August number and update the chart to match.
```

Mentioning `@claude` is one way to direct a comment to Claude. Sending it with **Send to Claude** is the other.

The comment goes to the Claude session behind the Slack thread that published the page, and the thread's long silence is no obstacle. Claude's answer may appear in the page's comment thread, in the Slack thread, or in both places. Because Marco asked for a change, Claude edits the page and publishes the new version to the original link, so colleagues who have the page open see the August figure.